Suppose a colleague asked Claude to use a connector's tool five minutes ago, and you now want to see that call on the Docker Compose host of your Claude Enterprise MCP tunnel. The verification command won't display it, since it reads only 2 minutes back in the log of the tunnel's proxy. Have the colleague make the call again, and within 2 minutes of it run this against the `mcp-proxy` service:

```bash
docker compose logs --since 2m mcp-proxy | grep "request completed"
```